**New to Claude Desktop on Claude for Government. The Plugins page has two lists and I only see a few items in each. What am I looking at, and is that everything?**

The first list, **Your plugins**, holds the plugins you already have installed. The list beneath it shows what your administrators have made available for you to use.

To see either list complete, select **Show all** beside it. That layout applies from Claude Desktop 19.9903.0 onward. On earlier versions, you reach the administrators' plugins by selecting **Discover** on the same page, and before 18.57950.0 the sidebar item is **Customize** rather than **Plugins**.